# Reference card: scripts for a PDF form Agent Skill

This card lists the commands that an example form-filling Agent Skill documents for Claude, followed by the checkpoint to add when the job is large.

**Extract the fields**

```bash
python scripts/analyze_form.py input.pdf > fields.json
```

**Check for overlapping bounding boxes**

```bash
python scripts/validate_boxes.py fields.json
```

The script returns "OK" or lists the conflicts.

**Apply field values to the PDF**

```bash
python scripts/fill_form.py input.pdf fields.json output.pdf
```

The entry for `fill_form.py` spells out the full command with all three arguments, so Claude knows exactly what to run.

**Render pages for visual analysis**

```bash
python scripts/pdf_to_images.py form.pdf
```

Whenever an input can become an image, Claude's vision capabilities can help it analyze layout and structure. Here Claude examines each page image to identify form fields, seeing their locations and types. The Skill author must write `pdf_to_images.py`; it is not supplied.

**Add a checkpoint for bulk updates**

Updating 50 fields from a spreadsheet invites four kinds of mistake: referring to fields that do not exist, producing conflicting values, skipping required fields, and applying updates incorrectly. The remedy is an intermediate plan file, `changes.json`, checked by a script before anything is applied. The sequence is analyze → create plan file → validate plan → execute → verify.

**Word the validator's errors for repair**

A terse failure gives Claude little to act on. A verbose one names the problem and offers the valid alternatives:

```text
Field 'signature_date' not found. Available fields: customer_name, order_total, signature_date_signed
```

From that message, Claude can see which name was wrong and which names it may use in the corrected plan.